Daniel, a developer on an internal tools team, was asked to automate data pulls from a vendor's procurement portal. He found that it has no API. The next two requests in his queue look similar: a CRM that sits behind the company's single sign-on, and a customer support tool in which every ticket needs triage.

All three are the kind of system that Claude in Chrome suits. With it, Claude works through the browser interface: it navigates the portal, pulls what is needed, and acts on it the way the person using the system would. Daniel's colleagues log in themselves, since Claude can't sign in to a tool for anyone, and Claude uses that authenticated session. By default, Claude in Chrome asks before sensitive actions, and the colleague can approve or deny each one.